Box-office staff at a theater ask Claude which seats remain, and the answers come from ticketing MCP servers behind an MCP tunnel in Claude Enterprise. A credential leaked this morning and was cancelled moments ago. The developer wants to tell staff that nobody else can intercept lookups now, and wonders whether that is true yet.

It isn't quite. The credential was a connect token, which a cluster or host uses to connect to Anthropic. Revoking it stops new connections, but open ones last a little longer: they end within about 5 minutes, or within 1 hour during an outage of Anthropic's token check. Until they end, whoever holds the token can take the theater's requests, and those requests can fail. The holder can't read them with only the token.

The developer can warn staff of possible failed lookups and deploy new connect tokens without waiting for the connections to end.